**Very large requests turned away at busy moments**

A data engineer's script sends long documents to Claude through her agency's Claude for Government gateway. On busy mornings some calls come back refused, while a colleague who works in Claude Code hasn't had to do anything about it.

Release 2026.11.06.1 made a breaking change to the gateway: it began answering chat and token-count requests with status `429` and a `Retry-After` header when too many very large requests are in progress. Claude Code retries on its own, which is why her colleague needs no workaround.

Her own script has to handle the response itself. When it receives a `429`, it should read `Retry-After`, wait accordingly, and send the request again. The same handling belongs on the calls that count tokens, since those can get the same answer as chat requests.